To learn which of Claude's capabilities are relevant to a particular job, a beginner can state their role to Claude and receive a guide personalized to that work. A teacher, for example, would tell Claude that they teach. On Claude Academy, this role-based starting point for new users is called Explore what Claude can do for you, part of the "Claude for personal use" collection.